Each time a client opens a stream on a Claude Managed Agents session, it decides afresh whether that connection gets live previews, the events sent while the model is still generating. The decision lives in the URL: one query entry per event type wanted, chosen from `agent.message` and `agent.thinking`. Asking for a different type, such as `agent.tool_use`, is rejected with status 400, and so is a list exceeding 100 entries. The query parameter that carries these entries is named `event_deltas[]`.